The Claude Platform Compliance API tracked two categories of activity as of its announcement by Anthropic on March 30, 2026. The first, admin and system activities, covers actions that modify access to or configuration of resources. The second, resource activities, covers user-driven actions that create or modify resource data. Adding a member to a workspace belongs to the first category, and creating a file belongs to the second.